Several account managers at a marketing agency on Claude's Team plan want Claude to follow the house style for client reports without being reminded each time. One of them goes looking through her personal settings for a way to switch this on, then messages the office administrator, who is the organization's Owner.

The feature is Claude Skills, saved procedures that Claude loads when a request matches them. Skills need Code execution and file creation turned on, as they run in Claude's secure sandboxed computing environment. On Team and Enterprise plans, an organization Owner controls both that setting and Skills. The administrator opens Organization settings > Plugins & skills and goes to the Policy tab, where both are managed.

The Settings > Capabilities check applies to Free, Pro, Max and Ultra plans; on Team or Enterprise the decision belongs to the Owner.